**Narrower `scope` on a refresh: limit and reset**

A narrower `scope` lets a refresh request in signing in with Claude (Beta Service) ask for less than the person granted. Its limit is that every listed scope must be one that the person approved. The reset is to leave `scope` out of a refresh: the response then covers each approved scope that is still turned on for the app, and this works after a narrower refresh as well.